"Claude on Google Cloud" is a course in Claude Academy about working with Anthropic models through Google Cloud's Agent Platform. Its coverage spans setup, prompting, tool use, RAG (retrieval augmented generation), agents and production deployment patterns. The subject throughout is the use of Claude models on Google Cloud, from first configuration to the patterns for running them in production.